**Showing how customers spread across process paths**

A team may want to see at a glance how many customers take the main route through a process, how many take alternatives and how many drop off. Bands of different widths answer this: a wide band marks the most common route, and a thin one marks a route that few take. This form is the Sankey flow diagram, and Claude can build an interactive one by analyzing uploaded process documentation.